What happens when an AI agent guesses wrong about a bug? A skeptical backend developer asks this before letting one near his codebase. Anthropic's case study on Firecrawl records such a wrong turn, visible in a Slack thread through Claude Tag, Anthropic's agent for team channels. In Firecrawl's agent product, a follow-up question was showing the previous answer's results table. Claude first blamed how the frontend polled for results, while flagging the server as a possibility. When Claude tested its own fix, the bug was still there, so it kept looking. The real cause was in the agent's backend sandbox, which saved files one folder too deep. Claude's nine-line fix passed all four production QA checks, and the team closed the frontend pull request instead of shipping it.